"What do I put in the options, and how do I write the number?" A developer at a board-game review site is building a history view of the bulk summarization jobs sent to Claude. Her first Go draft sets the limit to a bare `20`, and she is unsure of the struct's name.

For the Message Batches API, which runs Messages API requests asynchronously, the Claude Go SDK takes listing options in `anthropic.MessageBatchListParams`. Its `Limit` field is set through the `anthropic.Int` helper, as in `Limit: anthropic.Int(20)`.

```go
params := anthropic.MessageBatchListParams{Limit: anthropic.Int(20)}
iter := client.Messages.Batches.ListAutoPaging(ctx, params)
for iter.Next() {
    fmt.Println(iter.Current().ID)
}
if err := iter.Err(); err != nil {
    log.Fatal(err)
}
```

In this call the struct comes directly after the context, with no batch ID before it.